**How can my client tell how many Claude API requests it has left?**

*I'm new to this and would like to slow down before I get rate limited. Does the response say anything useful?*

It does, through three response headers that describe the request rate limit:

- `anthropic-ratelimit-requests-limit` is the maximum number of requests allowed within any rate limit period.
- `anthropic-ratelimit-requests-remaining` counts the requests you have left before being rate limited.
- `anthropic-ratelimit-requests-reset` is the time at which the request limit is fully replenished, written in RFC 3339 format.

Watch the remaining count to decide when to slow down. The Claude API uses a token bucket algorithm, so capacity refills continuously up to your maximum. The reset header marks when the refill is complete, which means some capacity comes back before that time.